**What `poster` produces**

`poster`, the worker that holds write tools in the Month-End Closer managed-agent template from Anthropic's anthropics/financial-services repository, produces the close package. The package is an `.xlsx` file whose name includes the entity and the period:

```
./out/close-package-<entity>-<period>.xlsx
```

Despite the worker's name, the template does not post journal entries. Journal entry (JE) drafts are staged, not posted to the general ledger (GL).